To find the files belonging to a single Claude Managed Agents session (beta), list files through the Files API and restrict the results by session ID. That restriction works only with the beta header `managed-agents-2026-04-01`, which the Python call supplies through `betas`. The request goes to `GET /v1/files` (CLI: `ant beta:files list`), and the filter parameter is `scope_id`, spelled `scopeId` in Java, `scopeID` in PHP and `ScopeID` in C# and Go.

```python
files = client.beta.files.list(scope_id="sesn_abc123", betas=["managed-agents-2026-04-01"])
```